**Q: We're connecting a huge catalog of internal actions to Claude. How many tools can be deferred or defined mid-conversation before the API refuses?**

The ceiling is 10,000 in each of two counts. In the Messages API's `inline-tools-2026-09-15` beta, a request fails when, after any message, either of these is true:

- More than 10,000 deferred tools (declared with `defer_loading: true`) are available.
- More than 10,000 tools defined after the first user message are available.

The failure is a 400 error with `error.details.error_code` set to `available_tools_limit_exceeded`. The counts apply after any message, not only the last one. The same code also covers two 4 MB (4,194,304 bytes) limits, one on still-available definitions sent after the first user message and one on the rendered tool text.